Picture a response in which Claude asked for a web search, which the Claude API performs, and in parallel asked for your application's order lookup tool. The search has no result yet, so the turn may look paused. It is not reported as `pause_turn`, because that value is never used while a client tool call is unanswered. Since the lookup must be run by your code, the response carries `stop_reason: "tool_use"`.